**Running a long eval without blocking the conversation**

The `/claude-api hillclimb` workflow improves a Claude-powered app by repetition: run a fixed eval, read the failures, change the code, and run again. One eval run can last anywhere from minutes to hours, so in an interactive session the agent driving the loop does not wait on it. It launches the eval runner as a single `Bash` call with `run_in_background: true`, and the user can keep asking questions while the run proceeds. A completion notification arrives once the command exits.

The thing placed in the background is the eval command itself. It is not handed to an `Agent` or wrapped in a subagent. The loop has exactly one subagent, the analyzer, which can be spawned while the run is going when that is useful. Short tasks, such as applying the round's change and writing the `vN/change.*` record (where `vN` is the round's directory), stay in the main session.

The background call needs an explicit `timeout`. A background `Bash` command that has none may be stopped after 30 minutes, which would cut off a run that needs an hour. The value should cover the whole run and is normally at most 7200000 ms.

Some evals outlast even that limit. This is recoverable, because the runner's resume is idempotent at the level of (case, rep), meaning one test case and one repetition of it. When the runner is stopped at its limit, the agent re-launches the identical command, and it continues from where it stopped.